`icons` is an optional field of a Model Context Protocol (MCP) `Tool`, holding an array of sized icons that a client can display in a user interface. Under the 2026-07-28 schema, clients that support rendering icons MUST handle at least `image/png` and `image/jpeg` (and `image/jpg`). They SHOULD also handle `image/svg+xml`, which is scalable but requires security precautions, and `image/webp`.

```json
"icons": [
  {
    "src": "https://example.com/weather-icon.png",
    "mimeType": "image/png",
    "sizes": ["48x48"]
  }
]
```